An intern on an infrastructure team has been handed the ID of an existing agent environment and asked to pull its details into Terraform. He wonders how many fields he must fill in, and whether he can rename the environment in the same block.

With the `anthropic_beta_environment` data source in the Anthropic Terraform provider (public beta), he needs to supply only one value. The single required argument is `environment_id`, a String. One more argument is optional: `betas`, a List of String. Every other attribute, including `name`, is read-only, so he can read those values from the block but cannot set them there.

```hcl
variable "environment_id" {
  type = string
}

data "anthropic_beta_environment" "assigned" {
  environment_id = var.environment_id
}

output "environment_name" {
  value = data.anthropic_beta_environment.assigned.name
}
```